**Glossary: `ant` CLI terms for administering a Claude Console organization**

**`org:admin` scope.** The scope that lets a short-lived access token manage the organization.

**Profile.** A name under which the `ant` CLI signs in. Admin work uses a separate one, as in `ant auth login --profile admin --admin`.

**Active profile.** The profile marked with an asterisk in the output of `ant profile list`. An admin sign-in makes `admin` active, so record the earlier one first. Afterwards, return to it with `ant profile activate` and its name, for example `ant profile activate default`.

**`--admin`.** A flag of `ant auth login` that appends `org:admin` to the scopes a sign-in already requests.

**`--scope "org:admin"`.** The replacement for `--admin` when sign-in fails with `This organization doesn't allow signing in without an API key`. Its token manages the organization and can't call Claude.

**`ant auth print-credentials`.** With `--profile admin --access-token`, this command outputs the `admin` profile's access token, and a rerun gets a new one if the old one has expired. It is normally wrapped like this:

```bash
export ANTHROPIC_AUTH_TOKEN=$(ant auth print-credentials \
  --profile admin --access-token)
```

**Credential on disk.** What the `admin` profile keeps even after you activate another profile.

**`ant auth logout --profile admin`.** Revokes that profile's tokens on the server and deletes its credential. It suits someone who has switched back and won't need the credential for the next admin session.

**`ant auth logout --all`.** Revokes the tokens on the server and removes every profile and credential. It is meant for someone with no other profile, so that the one used for the admin sign-in doesn't remain active.